When a service account already exists in an Anthropic organization, it can be brought into Terraform by supplying its ID. The public beta Anthropic Terraform provider (`anthropics/anthropic`) documents the following command, where `<service_account_id>` stands for that ID:

```shell
terraform import anthropic_service_account.example_service_account '<service_account_id>'
```

The command is `terraform import`, and the resource type that receives the imported identity is `anthropic_service_account`.